**Where an `rvc_...` ID goes in a Claude API request**

An identifier that begins with `rvc_` names a compliance review case in the Claude API, meaning a set of flagged messages that Anthropic sent to an organization for review. To read that case with the beta Get Review Case endpoint, the identifier goes at the end of the URL path, after `/v1/compliance/review/cases/`, in a GET request. That last path segment is the string parameter called `case_id`.